**Login works on the server machine but not from a laptop**

A developer building a recipe-planning app signs in to his agent server's web page without trouble at `localhost`. A teammate tries the same page from her laptop, using the machine's network address over plain HTTP, and can't sign in.

This is expected with self-hosted Claude Managed Agents. The console, the browser interface served at the same address as the server's API, supports sign-in over plain HTTP at only two hosts: `localhost` and `127.0.0.1`. Any other address needs HTTPS.

The fix is to put a proxy that terminates TLS in front of port 8400, so browsers reach the console at an HTTPS address such as `https://cma.example.com/`. HTTPS is one of three sign-in setup steps. The administrator also sets up single sign-on with the terminal login and adds the console's address to that login's application in the identity provider.